A single constant named `BETA` sits at the top of an onboarding module for an agriculture-advice app on Amazon Bedrock. Its author used `platform-efs-attestation-2026-11-05` to create a farm cooperative's user profile and intends to send it again when attaching the cooperative's project, once he finds the method for that.

Neither part holds for Enterprise Frontier Safeguards (EFS). The Anthropic SDK has no method for the link endpoint, so Python code sends a custom request through `client.post`. That request also carries a different beta value:

```python
import os
import anthropic

client = anthropic.Anthropic()

profile_id = "uprof_011CZkZCu8hGbp5mYRQgUmz9"

link = client.post(
    f"/v1/user_profiles/{profile_id}/providers/aws/bedrock_workspaces",
    cast_to=object,
    body={
        "workspace_arn": "arn:aws:bedrock:us-east-1:123456789012:project/proj_abc123def456",
        "application_token": os.environ["APPLICATION_TOKEN"],
    },
    options={
        "headers": {"anthropic-beta": "user-profiles-bedrock-workspaces-2026-10-21"},
    },
)
```

The module therefore needs two constants, one for creating the profile and one for linking. The client's credential must belong to an Organization Admin.